Condition 4 of the SIL Open Font License 1.1 concerns the names of a font's Copyright Holder(s) and Author(s), the latter being the people who contributed to the licensed files. Those names shall not be used to promote, endorse or advertise any Modified Version, that is, any derivative. There are two exceptions: acknowledging their contributions, and use with their explicit written permission. Anthropic's anthropics/skills repository reproduces the license in THIRD_PARTY_NOTICES.md.